**Claude Security: baseline scan and ongoing scans**

Claude Security's continuous monitoring begins with Claude running a deep baseline scan of the connected repositories. After that, Claude scans code changes regularly, based on their risk and complexity, so the list of findings (reported vulnerabilities) stays close to the current state of the code. Announcing the feature on October 21, 2026, Anthropic noted that a single scan captures only one moment and said teams had asked for coverage that stays current without anyone having to schedule it.